An engineering manager at an accounting-software firm has a problem with the listing request her team filed for its Claude integration. She has read everything shown on the submission's page, believes the matter needs Anthropic's attention, and is about to post on social media in the hope that someone notices.

A direct channel exists. For escalations about a Connectors Directory submission, meaning a remote MCP server or MCP App submitted as a connector, the author emails `mcp-review@anthropic.com`.

Before writing, she can confirm the current state in the developer portal at claude.ai/directory/manage, where the status and any reviewer feedback appear. A wait may have an ordinary cause: some submissions get a review from a person, and those times vary with queue volume. An approved connector also stays unlisted until someone selects **Publish**.